`test-fixtures/corpus/threads/INC-2020.md` is a fictional test fixture in Anthropic's GitHub repository anthropics/oncall-kit, the reference kit for putting Claude in a team's incident channel. Its heading carries the label "FICTIONAL — test fixture", and no real incident lies behind it. The file is a sample incident thread dated 2026-06-21. An alert bot reports `mq-depth` firing, and a made-up engineer, Dan Kovac, looks at the `mq.depth` panel, searches the coordinator logs with `grep 'lease\|lock' coordinator.log`, and checks whether a deploy touched the coordinator. He names the root cause as "serialized giant PR again", fixes it with "split batches", and resolves once metrics return to baseline.